**Marking where inserted data starts and stops in a Claude prompt**

When a prompt template fills in a variable with outside data, Claude benefits from seeing exactly where that data begins, where it ends and what it is. Three lines accomplish this: a descriptive label in angle brackets, the placeholder for the data, and the same label again with a slash to close it.

```
<sales_records>
{sales_records}
</sales_records>
```

This arrangement is XML tag wrapping. The tag name, `sales_records` in this case, is a custom name chosen to describe what the placeholder will contain.